Legacy Zero Data Retention (ZDR) combined with a Business Associate Agreement (BAA) with Anthropic determines where a company uses Enterprise Frontier Safeguards (EFS), the beta for Claude. A company that has both uses EFS in a new organization. It should not confirm that its current organization is free of protected health information (PHI). That warning covers both routes for confirming: the Verification Portal and the Anthropic account team.